**Q: We've always sent the `fine-grained-tool-streaming-2025-05-14` header. After adding the new computer toolset we get a 400. Can I simply delete the header?**

Deleting it is half the fix. The Claude API returns a 400 error when that beta header accompanies the `computer_toolset_20260801` computer use toolset, so it has to go. But if you only remove it, fine-grained streaming switches off, and no error tells you so.

Replace the header with a per-tool setting. On each user-defined tool (one you define yourself) that needs fine-grained streaming, add this field to the tool's definition:

```json
"eager_input_streaming": true
```

Go through your own tools during the migration and set the field on all that relied on the header.